When MCP by itself cannot cover a Zoom use case, the duties of the REST API are to be defined separately in the plan. Where MCP is judged appropriate, the plan should name the likely Zoom MCP surface along with the assumptions about transport. Claude receives both directions from /setup-zoom-mcp, a skill in the partner-built Zoom plugin in Anthropic's knowledge-work-plugins repository.